**Q: Does setting `CLAUDE_CODE_PROVIDER_MANAGED_BY_HOST` change how my `managedSettings` get treated in the TypeScript Agent SDK?**

It does, for three keys. `managedSettings` carries the policy-tier settings your host process gives the spawned session. On machines with admin-deployed managed settings, those values are normally ignored unless the admin allows merging, and merged values go through a restrictive-only filter. When the host sets `CLAUDE_CODE_PROVIDER_MANAGED_BY_HOST`, Claude Code instead reads these three straight from the payload:

- The host's model configuration, on Claude Code v2.1.222 or later.
- `modelPricing`, when no managed source sets it, on v2.1.246 or later.
- The `ENABLE_TOOL_SEARCH` env entry, on v2.1.247 or later.

The SDK version tracks the bundled Claude Code version, so each key needs an SDK release with the same patch number or later.